**What event sequence should I expect when a Claude Managed Agents agent consults its advisor?**

A consultation, in which the session's primary thread asks the advisor model for mid-turn guidance, runs in a platform-spawned thread named `anthropic.advisor`. In Managed Agents (beta) it typically produces five events in this order:

1. `session.thread_created`
2. `session.thread_status_running`
3. `agent.thread_message_received`, which carries the advice
4. `session.thread_status_idle`, with `stop_reason: end_turn`
5. `session.thread_status_terminated`

Treat this as the usual sequence, not a contract. The advice event is not guaranteed to arrive ahead of the advisor thread's idle and terminated events, so step 3 can come after them.